**The `add-imap-uid.sql` migration**

`add-imap-uid.sql` is an SQL migration in the email-agent demo of the anthropics/claude-agent-sdk-demos repository. Dated 2025-10-28, it added a column named `imap_uid` to the `emails` table of the demo's database. The column stores IMAP server UIDs, the identifiers that an IMAP mail server gives to messages. The file is kept in the demo's `database/migrations` directory and is applied to `database/emails.db`.